The `computer_toolset_20260801` entry declares computer use for Claude Opus 5.6. It takes no `name` and no display dimensions, and the beta header of the earlier tool version, such as `computer-use-2025-11-24`, is dropped. This Python SDK request shows the form on the Claude API:

```python
client.messages.create(
    model="claude-opus-5-6",
    max_tokens=4096,
    tools=[{"type": "computer_toolset_20260801"}],
    messages=[{"role": "user", "content": "Open the display settings."}],
)
```